**Q: Odd thing: in our cross-workspace Slack channel, Claude Tag sometimes says it "cannot respond here" and other times says nothing whatsoever. Is it flaky?**

That pattern is expected. In an Enterprise Grid channel whose workspaces are paired to different Claude organizations, or where Claude can't confirm they share one, Claude Tag posts "This channel is shared among several Claude workspaces, so Claude cannot respond here." in only two situations: someone mentions Claude directly, or someone addresses it in a thread it already joined. Every other message in the channel gets no reply at all. The silence and the refusal reflect the same condition, and a direct mention is what brings out the explanation.